**`provenance`** tells where a turn's content came from in Claude Compliance API local session messages. Null, the common case, means verified content: on an assistant message, content Claude produced during the session; on a user message, content the client sent in a user turn, not necessarily written by a person. Otherwise it is an object discriminated on `type`: `content_unavailable` (the `content` is empty and `reason` says why), `client_asserted` or `synthetic_marker`. Callers should tolerate `type` values they do not recognize.